**Decision Guide: Matching a Task to the Stripe Plugin for Claude**

**Does the task fall within the plugin's stated range?** The Stripe plugin's marketplace listing presents it as a way to accept payments and manage a business with Stripe, and to build and debug integrations with help from the Docs. The same description covers setting up hosting, domains and databases, as well as incorporating a company with Stripe Atlas.

**Are you choosing how to build checkout?** The plugin steers developers toward Stripe-hosted checkout and the Payment Element. It also warns against legacy patterns, and the Charges API is the example that its listing names.

**Do you have a Stripe error in hand?** Use `/explain-error` and place the error code or message after the command. You receive a plain English account of the error, its common causes and remediation code.

**Do you need to test a particular payment scenario?** Use `/test-cards`, which quickly brings up test card numbers for different cases. Declined payments, 3D Secure and fraud testing are among them.

The two commands serve different needs. `/test-cards` supplies card numbers for a scenario that you want to try, whereas `/explain-error` starts from an error code or message that you already have and want to understand and fix.